**`/usage-credits` for Enterprise organizations in Claude Code**

`/usage-credits` became available to three kinds of Enterprise organization in Claude Code 2.1.248 (August 27, 2026): those billed through AWS Marketplace, self-serve Enterprise organizations, and Enterprise trials. The command let a member of such an organization send a request to their admin for a higher usage limit.

```
/usage-credits
```